The deploy-rollout triage reference in the On-Call Kit warns against blaming a deploy too quickly. If a regression follows a deploy but the deploy diff looks unrelated, and a flag ramp advanced in the same window, the cause is usually the flag and not the deploy. The investigator should check the `flags` history for that window first. The reference states its principle about the deploy and flag records this way: "the two change feeds are read together or not at all".